Lenka sells ceramics online. Her shop software issues most customer invoices, and she tracks the occasional wholesale order in a spreadsheet she keeps by hand. Her bookkeeper wants all of them in wflow.com, and retyping them is not appealing.

The `issued-invoices-import` skill, part of the Wflow plugin for Claude, fits her case. It imports issued invoices, meaning outgoing ones, that were created in another system. That system can be an invoicing tool, an e-shop, an ERP or a hand-kept Excel file, so both of Lenka's sources qualify. The data can come from any xls, xlsx or csv file. The skill loads the invoices into wflow.com through the wflow MCP, which is why the Wflow plugin needs the wflow MCP server.